Directory sync in Claude for Government was changed in release 2026.09.29.1 for members who leave a mapped directory group. If the group is mapped to a self-managed seat tier that has no seat limit, the member keeps that seat tier after leaving. The tier stays until another group's mapping moves the member or an admin does.